`destination_id` is the one path parameter of the Claude API's Delete a Telemetry Destination endpoint. It is a string holding the ID of the destination to remove, and such IDs have the form `tdst_...`. The value fills the last segment of the path in `DELETE /v1/organizations/telemetry_destinations/{destination_id}` and selects which of the organization's telemetry destinations is deleted.